**Installing the Receipts plugin**

Receipts, the plugin that builds a personal Claude Code impact report from a user's session transcripts, is installed with a single command in Claude Code:

```
/plugin install receipts@claude-plugins-official
```

The part before the `@` sign, `receipts`, is the name of the plugin. The part after it, `claude-plugins-official`, is the name of Anthropic's marketplace for Claude Code, which is where the plugin comes from.